**Q: I work at the bench, and a colleague said Anthropic has a safety policy that resembles our biosafety levels. What is it?**

Your colleague means the Responsible Scaling Policy. It is Anthropic's voluntary framework for assessing and mitigating catastrophic risks as model capabilities advance. The comparison comes from Anthropic itself: its Enterprise AI Transformation Guide for Life Sciences describes the policy as structurally similar to the biosafety levels that already govern lab work. The guide lists the Responsible Scaling Policy among the governance resources that, Anthropic says, many life sciences customers have found useful.